**How should I wire the Zoom Video SDK UI Toolkit into a React component so that the session gets cleaned up?**

Attach a `useRef` to a container div, call `uitoolkit.joinSession` inside `useEffect`, and call `uitoolkit.closeSession` in the effect's cleanup function. The dependency array is `[jwt, sessionName, userName]`.

```jsx
import uitoolkit from "@zoom/videosdk-zoom-ui-toolkit";
import "@zoom/videosdk-ui-toolkit/dist/videosdk-zoom-ui-toolkit.css";
import { useEffect, useRef } from "react";

function VideoSession({ jwt, sessionName, userName }) {
  const containerRef = useRef(null);

  useEffect(() => {
    const config = {
      videoSDKJWT: jwt,
      sessionName,
      userName,
      sessionPasscode: "abc123",
      featuresOptions: { video: true, audio: true, chat: true, users: true, leave: true },
    };

    if (containerRef.current) {
      uitoolkit.joinSession(containerRef.current, config);
    }

    return () => {
      if (containerRef.current) {
        uitoolkit.closeSession(containerRef.current);
      }
    };
  }, [jwt, sessionName, userName]);

  return <div ref={containerRef} style={{ height: '600px' }} />;
}
```